**Verifying gateway sign-in on one machine with no ingress**

Testing authentication locally under Docker Compose, with no ingress in front of Claude apps gateway (the self-hosted service that signs Claude Code users in through a corporate identity provider), means pointing everything at port 8080 on localhost. The two command-line checks become:

```bash
curl -s http://localhost:8080/.well-known/oauth-authorization-server | jq
curl -s -X POST http://localhost:8080/oauth/device_authorization | jq
```

The OAuth client registered in the identity provider needs `http://localhost:8080/oauth/callback` as an additional, second redirect URI. For the browser check, the gateway builds its links from `public_url`, so write `public_url: http://localhost:8080` in `gateway.yaml` and then restart the gateway.